**Single-day summaries or user activity: which method?**

Single-day activity summaries for an organization come from the path `/v1/organizations/analytics/summaries`, typed as `BetaAnalyticsSingleDayActivitySummariesPageCursor`; the Anthropic TypeScript SDK reaches it through `summaries.list`. User activity records come from `/v1/organizations/analytics/users`, typed as `BetaAnalyticsUserActivitiesPageCursor`, and the matching method is `users.list`. Each request uses GET, and the two methods are beta features found under `client.beta.organization.analytics`.

```ts
// Single-day activity summaries
client.beta.organization.analytics.summaries.list({ ...params })
// User activities
client.beta.organization.analytics.users.list({ ...params })
```